**Q: Where does Claude Code save my login on Linux and Windows, and who can read it?**

On Linux, Claude Code writes credentials to `~/.claude/.credentials.json` and sets the file mode to `0600`.

Windows uses the equivalent path under your profile, `%USERPROFILE%\.claude\.credentials.json`. Protection works differently there: the file inherits the access controls of your user profile directory, and by default those restrict it to your user account.

Both paths are the defaults. If you've set the `CLAUDE_CONFIG_DIR` environment variable, Claude Code keeps `.credentials.json` under that directory instead, so look there first.